**Claude Science compared with Claude Code**

Anthropic's Claude Science product guide separates Claude Science from Claude Code by asking what the work produces. If the output is software that ships to other teams, the guide says to use Claude Code. If the output is an analysis, a figure or a result, it says to reach for Claude Science.

| | Claude Science | Claude Code |
|---|---|---|
| What it is | An application for the digital steps of research | Anthropic's command-line interface for software engineering teams |
| Best for | End-to-end research analysis with full provenance | Agentic software engineering inside a repository |
| Record keeping | Provenance tracked for every artifact | Pipelines and tools built under version control |
| Output | Analysis, figure or result | Software shipped to other teams |

On the Claude Science side, the work runs from literature review and experiment design through data analysis, figure generation and writeups. Provenance tracking lets a result be reproduced and defended. The guide's sample request concerns single-cell RNA sequencing (scRNA-seq): "Run QC and clustering on this scRNA-seq dataset, show me the UMAP, then subset to immune cells and redo the marker analysis."

Claude Code runs in the terminal and the IDE. Within life sciences it supports scientific computing, biostatistics programming and platform groups, which build and maintain production pipelines and internal tools.

Pipelines appear on both sides. The guide lists them among the parts of a Claude Science analysis, alongside literature, figures and writeup, and it also names production pipelines as Claude Code work. Its rule about outputs is the way to tell the two cases apart.